**What `planning_text` contains once captured**

`planning_text`, in the Claude Cookbook notebook "Generate synthetic test data for your prompt template", stores Claude's plan for generating test values together with its enclosing tags. The Python code takes the text captured by the regular expression match `planning_match`, strips the surrounding whitespace, and puts it between an opening `<planning>` tag and a closing `</planning>` tag, each separated from the body by a newline. Printing the variable shows the full tagged block.

```python
planning_match = re.search(r"<planning>(.*?)</planning>", result, re.DOTALL)
if planning_match and not planning_text:
    planning_text = "<planning>\n" + planning_match.group(1).strip() + "\n</planning>"
```